**I've read that AI mostly helps non-coders ship software. Does Anthropic's founder's playbook say it does anything for a strong engineer who knows little about business?**

It does, and it presents the benefit as running in both directions. According to Anthropic's "The founder's playbook: Building an AI-native startup", a person with no engineering background can now build production software that brings their idea to life. The same passage says that a technically adept founder with little business knowledge can easily produce a go-to-market strategy, a financial model and a highly polished pitch deck. The playbook offers both cases as evidence that AI-native startups are changing what it means to be a founder.